`configs`, `default_config` and the system defaults are the three layers through which an `mcp_toolset` resolves tool settings in the MCP connector, a beta feature of the Claude Messages API for remote Model Context Protocol (MCP) servers. From highest precedence to lowest:

1. The tool's own entry in `configs`.
2. The set-level `default_config`.
3. The system defaults, `enabled: true` and `defer_loading: false`.

Each field is resolved separately, so a field that one layer leaves unset gets its value from the layer below.